The bedrock-runtime variant of Amazon Bedrock lists sixteen models for adaptive thinking, all through the Messages API. They are Claude Fable 5.2, 5.1 and 5; Claude Mythos 5.2 and 5.1; Claude Opus 5.6, 5.5, 5, 4.8, 4.7 and 4.6; Claude Sonnet 5.6, 5.5, 5 and 4.6; and Claude Haiku 5.5. With adaptive thinking, Claude determines on every request whether to think and for how long.